The identity lead at a regional bank is setting Claude up to obtain access from the bank's token server. His tokens come from `https://auth.example.com/oauth2/token`, but he types an issuer on a different host and the form refuses it.

He is in the **Connect an authorization server** dialog of Claude Tag's **Federated agent access** page, which shows: "The issuer URL must be an https URL on the same host as the token endpoint. Leave it empty to use the token endpoint as the audience."

The **Issuer URL** value has two valid forms: an HTTPS URL on the token endpoint's host, or nothing at all. The token is only ever presented to that server, so its audience, the value naming who the token is for, must name that server. For his endpoint, an issuer such as `https://auth.example.com` meets the rule, provided it is the identifier the server uses. An empty field also works.